**Why fresh data doesn't appear right away above the message box**

Suppose a scheduled job rewrites a budget file while a user has Claude Desktop on third-party (3P) open. The text above the message box keeps the old figure, because nothing refreshes it on a schedule. The new figure appears after the app regains focus, the user switches to a different model, Claude finishes a turn, a turn's result comes in, or a session is opened. Those events are what cause the app to run the status line program.